Tomás has just taken over production planning at a furniture workshop. The previous planner organized everything in ClickUp, and Tomás first needs to find his way around how the work is grouped, then review and correct the details of one group of jobs.

Three tools of the ClickUp plugin for Claude deal with ClickUp spaces and lists, as opposed to individual tasks. A tool is a named operation that the plugin provides, and these three appear among the 13 on its Claude marketplace listing. To locate the right space, there is searchSpaces. To see the information about a list, there is getListInfo, and to change that information, there is updateListInfo. The plugin works through natural language commands, so Tomás could begin with an ordinary request such as "search my spaces for production."